Two weeks wasted re-learning a case is the cost that one Anthropic skill attributes to a law school clinic handover done without memos. By its account, clinics lose their whole workforce each semester, case knowledge walks out with the departing student, and a case file plus intake summary never suffices. The client, it says, sees a regression: unanswered calls while the new student catches up, and repeated questions. This is the reasoning given for `/semester-handoff` in the legal-clinic plugin of anthropics/claude-for-legal.